Samir has just committed a plugin folder at `plugins/deploy-tools` in the repository his company syncs to claude.ai. As the release engineer, he now has to describe where it lives so that members receive it.

The place for that is the repository's `.claude-plugin/marketplace.json`, the file that makes it a plugin marketplace by listing each plugin and its location. Organization sync on Team and Enterprise plans accepts a relative path as a plugin source when it starts with `./`, so his entry is:

```json
{
  "name": "deploy-tools",
  "source": "./plugins/deploy-tools"
}
```

The `name` identifies the plugin and `source` points to the committed folder. Samir keeps the leading `./` and writes the whole path, since a bare name listed under `metadata.pluginRoot` is rejected as an unsupported source.